**Q: Couldn't Magnific have patched its old agent with retries and guardrails instead of switching models?**

That approach did not solve the problem. At Magnific, the AI creative platform, hand-written guardrails and retries made every addition to the agent more expensive without fixing the failure. In Magnific's own evaluations, the setup that preceded Claude finished only 18% of multi-step tasks fully end to end. Paying customers bore the cost: studios lost time and credits and fell back on chaining tools by hand. Until that gap closed, Magnific couldn't confidently offer end-to-end agentic work, in which an agent carries a brief through to finished assets, to its enterprise customers.